# Worked example: riding out a 529 overload in Claude Code

Priya uses Claude Code v2.1.323 on the Anthropic API, outside fast mode. A request fails and the spinner shows `API error` followed by a countdown of the form `retrying in Ns · attempt x/y`.

**What she can infer.** A downed network or a reached plan usage limit would have been named immediately, so the cause is something else. The third attempt reveals it as a 529 overload. Had `CLAUDE_CODE_MAX_RETRIES` allowed fewer than three attempts, the final one would have named it. Her usual spinner tip is absent, as it has been during retries since v2.1.198, and the line under the countdown points to `status.claude.com`. A colleague on another provider or a gateway would see the host named in the message.

**Spreading the retries out.** The API is at capacity, so she widens the backoff, meaning the delay between retries:

```bash
export CLAUDE_CODE_OVERLOADED_RETRY_BASE_DELAY_MS=4000
export CLAUDE_CODE_OVERLOADED_RETRY_MAX_DELAY_MS=180000
```

The first variable moves the starting delay from 500 ms to 4000 ms. It needs v2.1.292 or later and tops out at 32000. The second raises the ceiling from 32000 ms so that later retries keep moving apart. It arrived in v2.1.296 and allows up to 300000, and her 180000 works because values over 64000 need v2.1.323 or later. A request sent in fast mode would ignore both settings.

**The overnight run.** For an unattended job she sets `CLAUDE_CODE_RETRY_WATCHDOG=1`, which makes both delay variables ineffective. Her control there is the total wait:

```bash
export CLAUDE_CODE_RETRY_WATCHDOG=1
export CLAUDE_CODE_RETRY_WATCHDOG_MAX_WAIT_MS=2700000
```

Each API request now spends at most 45 minutes waiting out `429` and `529` capacity errors. That variable requires v2.1.295 or later, and without it the wait would have no limit.